Opening his team's filing tracker for the first time, a legal operations manager wants a map of the file before he scrolls through it. He also wonders why one part near the top is empty. The file is `compliance-tracker.yaml`, maintained by the entity-compliance skill in Anthropic's claude-for-legal corporate-legal plugin, and it has three top-level blocks: `metadata`, `custom_jurisdictions` and `entities`.

```yaml
metadata:
  company: "[Company Name]"
  generated: "[date]"
  last_updated: "[date]"
  last_audit: "[date or null]"

custom_jurisdictions:
  []

entities:
  - name: "[Entity Name]"
```

The `metadata` block names the company and dates the file's generation, last update and last audit. The empty block is `custom_jurisdictions`, which holds manually added US states or countries that are not in the skill's built-in reference table. It stays `[]` until a new jurisdiction is encountered. The `entities` block lists the companies being tracked.